Hikers using a trail-planning app see canned messages such as "Checking the terrain…" while Claude builds a route. The developer would prefer to show something real.

Anthropic's example "Streaming thinking summaries" has the pattern: present a summary of Claude's thinking, its reasoning before answering, as it arrives, followed by the answer. The streaming request needs `display` set to `"summarized"`, since many models default to `"omitted"`, which returns thinking blocks with no text. On a model with adaptive thinking:

```json
{"thinking": {"type": "adaptive", "display": "summarized"}}
```

Timing depends on the model. On Claude Opus 5.6 and Claude Sonnet 5.6, each summary arrives after the reasoning ends, no request setting changes that, and a block can still be empty. The app keeps the stream open. For progress it can stream an estimated token count, or request thinking titles in place of summaries; both are in beta.